**Q: Checking my understanding of the Anthropic Terraform provider: `latest_version_id` on `anthropic_beta_skill` is always populated, so I don't have to handle a missing value?**

Correct. A Skill holds at least one version, so `latest_version_id` is always set. This read-only string attribute of the `anthropic_beta_skill` data source is the ID of the newest Skill Version. It is also what `latest` references resolve to, which makes it the attribute to read when you want to know which version `latest` points at for a given Skill.

```hcl
data "anthropic_beta_skill" "example" {
  skill_id = var.skill_id
}

output "newest_version" {
  value = data.anthropic_beta_skill.example.latest_version_id
}
```